A release manager named Owen sees three warnings in the result for his company's zipped plugin collection, yet the overall verdict is positive. He wonders whether the check is contradicting itself.

It is consistent. In the report from Validate Plugin Marketplace Archive (`POST /v1/organizations/plugin_marketplaces/validate_archive`), `valid` is true when `marketplace.json` is well-formed and a synchronization into claude.ai would skip no plugin. Warnings never make it false. If Owen wants warnings to block a release, his script must inspect `plugin_warnings` separately.

For a sanity check on size he can read `total_plugin_count`, the number of plugins that `marketplace.json` declares. It is 0 when that file could not be read, so a zero can signal a reading failure.

The Plugins API, which includes this endpoint, is for Claude Enterprise organizations only; it is unavailable to Claude Platform (Claude Console) organizations and organizations with HIPAA readiness enabled.